Payroll 5X quicker, client invoices created in 3X less time and bank transfers sent 2X faster were the results of handing financial admin to AI agents running on Claude. The transfer gain came with no need to search for a beneficiary, enter an amount or copy a reference. Nothing went out unapproved: the customer confirmed invoices before sending and approved payments before the money moved. These figures were reported by Qonto in Anthropic's customer case study.